**`URLElicitationRequiredError` as an `elicitation/create` equivalent (MCP SEP-1036)**

Returning `URLElicitationRequiredError` (`-32042`) is equivalent to sending an `elicitation/create` request, and clients must treat it that way. A server may prefer the error to a separate request because it shows that a particular elicitation is directly related to a client request that failed. Once the elicitation completes successfully, for example after a completion notification arrives, the client may retry the failed request automatically. This behavior is described in Model Context Protocol proposal SEP-1036 (created 2025-07-22), a Final proposal preserved as a historical record.